# Decision guide: limiting what Claude for M365 does without approval

The Claude add-ins for Excel, PowerPoint, Word, and Outlook have permission modes named "Ask before edits", "Accept all edits", and "Skip all permissions". Admins restrict them by adding slugs to the `disabled_features` configuration key. Start from the outcome you want.

**Users must stay in "Ask before edits".** Add `permission_mode.accept_all_edits`. Neither of the other two modes can be turned on, and anyone already using one returns to "Ask before edits". The add-in does not erase the mode saved on the device. That saved mode takes effect again for a user or file your setting doesn't cover, or after you remove the slug. The slug also leaves connector "Always allow" choices and Outlook's "Always allow mailbox search" as they are.

**"Accept all edits" is acceptable, but "Skip all permissions" is not.** Add `permission_mode.dangerously_always_allow`. Approval cards lose the "Dangerously always allow" button, which is the control that switches a user to the mode displayed as "Skip all permissions". Users already in that mode move to "Accept all edits".

**Claude must not delete mail.** Add `mail.delete`. Whatever the permission mode, Claude can no longer move messages to Deleted Items or Junk Email. In any add-in that has this slug, the Microsoft 365 connector's mail-deleting tools are blocked as well. Claude can still archive and file messages.

**Users must not always-allow a connector.** No slug does this, and no other configuration key does either. A button such as "Always allow FactSet tools" stays on the connector's approval card. What you can do is keep the connector away from users: omit its server from `mcp_servers`, or, when you manage the add-in from the Enterprise Admin Console, withhold the server there.